**`check_jti` on a federation issuer**

`check_jti` is a Boolean attribute of each issuer returned by the `anthropic_federation_issuers` data source in the Anthropic Terraform provider. It shows whether the jwt-bearer exchange enforces JTI single-use, a form of replay protection, for tokens from that issuer. The check applies only to assertions carrying a `jti` claim. Tokens without one are accepted without single-use enforcement.